**The verification step in Claude Code's agentic loop**

Verification is the step that decides whether Claude Code's agentic loop (gather context, take action, verify results) ends or repeats. It has two outcomes. When the results achieve what the prompt set out to do, Claude finishes and waits for the next prompt. When they fall short, Claude loops back and tries again, continuing until the results are complete and verifiable.